**Q: Could our AWS account ID or Google Cloud project ID show up in Claude Desktop usage reports?**

Yes, through the model identifier. In a third-party (Desktop 3P) deployment with usage analytics on, Claude Desktop reports the model exactly as your provider or configuration identifies it. That can be a plain ID such as `claude-sonnet-5`, or something longer.

For Amazon Bedrock, the identifier can be an inference profile ARN, which includes your AWS region and account ID. Claude Desktop 1.52386.0 and later mask the account ID before sending. For Google Cloud, the identifier can be a resource path that includes your project ID.